Deleting old promotions clears what is already in an inbox, but some senders keep filling it up again. When the goal is to stop receiving those messages, unsubscribing is the action to request. A user who has had Gmail scanned by Claude in Chrome, Anthropic's browser extension, can follow up by asking it to unsubscribe from the heavy senders, for instance every retailer responsible for more than 15 emails, rather than just removing their mail.